**Tracing a request to find who handles its data**

To learn how a conversation is handled when requests pass through an intermediary that your organization runs, follow each request to the upstream provider it is routed to, since that provider determines the handling. This is the LLM gateway configuration of Claude Desktop on third-party (3P), the mode that sends inference to an endpoint the organization chooses. When the processor is Anthropic and the governing document is your own Anthropic agreement, the configuration is the direct Anthropic API one.